The `compose` directory in a self-hosted Claude Managed Agents release archive shows whether the archive fits the current Docker Compose quickstart. An archive that lacks the directory contains an earlier release, and the quickstart's commands don't match it. The current release is available by asking the Anthropic account team. A deployment that is already running moves to the current release through the upgrade procedure for self-hosted Claude Managed Agents.